**My Managed Agents session went idle. How do I know why?**

*I treat every idle event as "the agent is finished", but sometimes it clearly isn't. Is there a way to tell?*

Idle does not always mean done. In Claude Managed Agents, the `session.status_idle` event includes a `stop_reason` field that explains why the session stopped and what kind of further action you need to take. Here is that field for a session waiting on you:

```json
"stop_reason": {
  "event_ids": ["sevt_123"],
  "type": "requires_action"
}
```

A `type` of `requires_action` means the session is blocked on your response, such as a `user.custom_tool_result` or a `user.tool_confirmation`. Another value, `budget_reached`, means the session paused at its spending cap. Branch on `stop_reason` before you decide that the run is complete.